**Picking a host operating system for a memory-mounting worker**

Rule out Windows when you select a machine for a Claude Managed Agents worker that will mount memory stores in a self-hosted sandbox (beta). Such hosts are unsupported, and the store directories have to live on a POSIX filesystem. The cause lies in how the worker opens memory files: it requires `O_NOFOLLOW`.